**CDK context variables in the long-horizon coding agent demo**

The GitHub repository anthropics/riv2025-long-horizon-coding-agent-demo holds an autonomous agent that builds full-stack applications from GitHub issues. It was built for the AWS re:Invent 2025 demo and is now archived and unmaintained. Its AWS resources are defined in an AWS CDK stack, and six context variables configure that stack. A context variable is a key-value setting handed to the CDK at deploy time, in this form:

```bash
cdk deploy -c key=value
```

| Variable | Default | Purpose |
|---|---|---|
| `projectName` | `claude-code` | Prefix for AWS resource names |
| `environment` | `reinvent` | Suffix for the stack name and for secret paths |
| `vpcId` | creates a new VPC | Selects an existing VPC |
| `agentCoreRoleName` | none (required) | Must be `claude-code-agentcore-role` |
| `agentRuntimeId` | `YOUR_AGENT_RUNTIME_ID` | Log group naming |
| `logRetentionDays` | `7` | CloudWatch log retention |

The six fall into three pairs. The first pair, `projectName` and `environment`, governs naming: one supplies the beginning of resource names, and the other supplies the ending of the stack name and the secret paths.

The second pair decides where the stack lands and which IAM role it works with, and neither can safely be left out. `agentCoreRoleName` has no default and only one acceptable value. `vpcId` does have a fallback behavior, creating a new virtual network, but the repository's Developer Onboarding Guide marks that fallback "don't do this".

Logging is the job of the last pair. The default for `agentRuntimeId` is only a placeholder string, and CloudWatch keeps logs for 7 days unless `logRetentionDays` is overridden.